**Taxes in the 3-statement-model skill are just pre-tax income times the rate, aren't they?**

Not quite. The rate applies to Taxable Income, which comes after net operating loss (NOL) utilization. Below EBIT and EBITDA, the formula reference of the 3-statement-model skill (model-builder plugin, Anthropic's anthropics/financial-services repository) runs as follows:

```
(-) Interest Expense
────────────────
EBT (Pre-Tax Income)
(-) NOL Utilization (from NOL schedule, reduces taxable income)
────────────────
Taxable Income
(-) Taxes (Taxable Income × Tax Rate)
────────────────
Net Income
  Net Income Margin %
```

Interest Expense is subtracted to get EBT, or pre-tax income. NOL Utilization, drawn from the NOL schedule, lowers EBT to Taxable Income. Taxes are Taxable Income × Tax Rate, and the statement ends at Net Income.